**Webflow plugin for Claude: ten of its tools**

The Webflow plugin for Claude, which links Claude to the Webflow website platform, lists these tools among the 24 on its Claude marketplace page:

```
data_component_builder
data_component_tool
data_element_builder
data_element_tool
data_whtml_builder
data_style_tool
data_variable_tool
data_fonts_tool
data_pages_tool
data_assets_tool
```

Three of these names end in `_builder`, and the other seven end in `_tool`. Components and elements each appear twice, once with each ending.